A developer at a bicycle rental company has been asked to put an automated support chat on the booking site. She has found that Zoom Virtual Agent can be started in more than one way on the web and wants to know which to try first.

The partner-built Zoom plugin in the GitHub repository anthropics/knowledge-work-plugins answers this in its Virtual Agent web example, "Campaign and Entry Patterns". It marks the Campaign-First Pattern as recommended. That pattern loads the web SDK with an API key, waits for the `zoomCampaignSdk:ready` event, and then calls `window.zoomCampaignSdk.show()`.

Entry ID is the other route, and the example labels it a fallback. It is meant only for flows that must collect data before the chat begins, where campaign configuration cannot handle that collection. If her booking flow has no such requirement, she starts with the campaign pattern.